Strict tool use (`strict: true` on a Claude API tool definition) makes tool inputs follow the tool's JSON Schema. It is supported on these models:

* Fable: `claude-fable-5-2`, `claude-fable-5-1`, `claude-fable-5`
* Mythos: `claude-mythos-5-2`, `claude-mythos-5-1`, `claude-mythos-5`, `claude-mythos-preview`
* Opus: `claude-opus-5-6`, `claude-opus-5-5`, `claude-opus-5`, `claude-opus-4-8`, `claude-opus-4-7`, `claude-opus-4-6`, `claude-opus-4-5-20251101`
* Sonnet: `claude-sonnet-5-6`, `claude-sonnet-5-5`, `claude-sonnet-5`, `claude-sonnet-4-6`
* Haiku: `claude-haiku-5-5`, `claude-haiku-4-5-20251001`